**Design note: an event layer for Claude Managed Agents**

This note describes a Python module that sits between an application and a Claude Managed Agents session. It builds on the session event stream, which is in beta (header `managed-agents-2026-04-01`).

**Routing.** Session, span and agent events, like the events the application sends, have type strings shaped as `{domain}.{action}`, such as `agent.message` and `session.error`. The module groups its handlers by domain.

**Outbound path.** The module sends two kinds of event. It uses `user.*` events to start the session and to steer it along the way, and `system.message` events to append system-level context.

**Inbound path.** Session events, span events and agent events come back from the session. They tell the application what state the session is in and how far the agent has progressed.

**Reconnection.** On attaching to an existing session, the module opens the stream before listing history, so the stream is already buffering while the list call runs.

```python
with client.beta.sessions.events.stream(session.id) as stream:
    history = client.beta.sessions.events.list(session.id)
    seen_event_ids = {past_event.id for past_event in history}

    for event in stream:
        if event.type == "event_start" or event.type == "event_delta":
            continue
        if event.id in seen_event_ids:
            continue
        seen_event_ids.add(event.id)
        print(event.type)
        if event.type == "session.status_idle":
            break
```

The filter order is deliberate. The `event_start` and `event_delta` types are dropped ahead of the ID check, events already returned by the history are dropped next, and each remaining event has its ID recorded before it is handled. The `print` call marks where the domain handlers go.